**Annotated record: three fields of an `anthropic_access` event**

Below is an excerpt of the kind of event that Access Transparency places in an organization's Compliance API Activity Feed when an Anthropic employee views covered Claude API content.

```json
{
  "type": "anthropic_access",
  "resource_details": { "type": "message", "id": "msg_0ExampleExampleExample" },
  "reason_code": "safety_review"
}
```

**`type`** tells you what happened. The value `anthropic_access` always marks a human view. A `cmek_preserve` event has the same fields but marks preserved content, and it should not be read as proof that a person acted. Anthropic writes it for every preservation, whether a human reviewer or an automated safety pipeline set it in motion. It is the sole event that automation can initiate.

**`resource_details.id`** identifies what was viewed. The `msg_...` value equals the `id` that the Messages API returned in the response body for that request. You resolve it by joining it against your own logs, which must already hold the response `id`. The join is as informative as the metadata stored with that ID. A log line that pairs `msg_0ExampleExampleExample` with an application name, an end user, and a conversation pins down exactly which request the reviewer opened.

**`reason_code`** comes from a closed set. The code `safety_review` means the content was viewed as part of a usage-policy or safety investigation.

None of these fields shows by itself that the record is unaltered. That check belongs to the transparency log (beta), a signed record of your Access Transparency events that can only be appended to. It supplies inclusion and consistency proofs, and you verify them on your own infrastructure, independently of Anthropic's serving systems.